A museum's audio-guide team keeps its caption rules in a long text that gets pasted into every prompt, while a helper script sits on one developer's laptop. They want to package both so Claude can use them.

A custom Agent Skill on the Claude API is that package. A Skill bundle is a directory with a `SKILL.md` file, whose YAML frontmatter holds a `name` and a `description`, along with any supporting scripts or resources. Placement matters at upload time: `SKILL.md` has to be at the upload root or at the top of a single enclosing folder. This layout uses one enclosing folder:

```text
caption_skill/
  SKILL.md
  check_captions.py
```

The frontmatter in `SKILL.md` could read:

```yaml
---
name: audio-guide-captions
description: Writes and checks captions for museum audio guides.
---
```